**Deciding the thinking type before a thread starts**

Moving from `"summarized"` to `"omitted"` between turns is possible in a Claude API message thread, but moving from `"adaptive"` to `"disabled"` is not. The first edit touches `display`, which remains adjustable along with the beta field `block_binding`. The second touches a part of `thinking` that is fixed. The restriction comes with use of the `thread` request field.